The data-sources reference for the growth-pulse skill, part of Anthropic's Small Business plugin, gives each revenue connector a best use. QuickBooks is best for realized revenue, the number that ties to the books. Stripe and PayPal are best for settlement timing, fees, refunds and subscription revenue. Square covers in-person and per-location revenue. Shopify supplies order counts, SKU-level revenue and repeat purchase rate.